**With my last identity provider a refresh token just came along with every login. My brand-new Claude sign-in app requests `openid email profile`. Shouldn't that include one?**

Those three scopes don't produce a refresh token. Signing in with Claude, which is in beta, has a fourth scope for that purpose, `offline_access`. It gives your app a refresh token that represents the other scopes you requested.

It is also the one scope that a newly created sign-in app lacks. `openid`, `email`, and `profile` are turned on from the start, but `offline_access` takes a manual step: open the app's **Permissions** tab and turn on **Offline access**. After that, add the scope to the request:

```text
openid email profile offline_access
```